**grtwo-docs tools**

The grtwo-docs plugin for Claude, which publishes and manages shareable documents, provides five tools. Its listing in the Claude marketplace names them in this order:

```
publish_document
get_document
list_documents
update_document
delete_document
```

The names line up with the actions that the listing describes: publishing Markdown or HTML, retrieving content by slug (a document's identifier), listing the user's documents, updating titles and body text, and deleting documents that are no longer needed.